**Which Claude Platform API handles an organization's admins?**

Managing the admins of a Claude Console organization through an API became possible in most organizations on January 7, 2027. The word "most" matters, because the change was not announced for all Claude Console organizations. The interface that received this ability was the Admin API, so that is the one a developer looks to for admin management on Claude Platform.